A ferry operator's app turns timetable changes into one-line notices. The developer wants Claude to start writing at once and hopes for one switch that works on every model.

On the Claude Messages API, the reasoning step before an answer is called thinking, and the field that turns it off is `thinking.type`. It has two off values, `"disabled"` and `"between_tools"`. Each model accepts one of them or neither, never both, so the value has to be chosen per model. Claude Haiku 5.5 and Claude Opus 5 take `"disabled"`, and Claude Sonnet 5.5 takes `"between_tools"`, all at `high` effort or lower.

The Models API reports what a model accepts. In the Python SDK:

```python
client = anthropic.Anthropic()

model = client.models.retrieve("claude-haiku-5-5")

if model.capabilities:
    types = model.capabilities.thinking.types
    print("disabled:", types.disabled.supported)
    print("between_tools:", types.between_tools.supported)
```

Sending a value whose `supported` is `false` returns a 400 error.